A mechanical contractor is bidding a job that includes controls integration, work he has never invoiced and has no listed rate for. Every other line has history behind it.

The proposal-builder skill in Anthropic's small-business plugin tells Claude not to invent a comparable job in this case. Instead it should leave a placeholder, be specific about what is needed, and build the rest of the proposal around it, as in the method's example:

```
Line 3 — Controls integration:  $______

I have no comparable for controls work in your history and no rate card entry.
Everything else is priced and ready. Give me a number for this line and the
proposal is done.
```

The pricing method calls that a five-second ask. A fabricated USD 4,200, by contrast, is a number the owner has to notice, distrust and replace, and he might not catch it.